**Glossary of delegation terms for Claude Managed Agents (beta)**

These terms describe multiagent sessions, in which one coordinating agent (the lead) hands work to other agents. The shapes are written as Python SDK dictionaries.

*Roster.* The `predefined_agents` list under `subagents` inside a `multiagent_20261001` block. One list can mix two kinds of entry: the ID of a separately created agent, such as `worker.id`, and the object `{"type": "self"}`, which stands for a copy of the lead. `[worker.id, {"type": "self"}]` is a valid roster.

*Spawn.* One delegation to a rostered agent, running in its own thread with a fresh context window. A roster entry is not used up by a spawn. A lead that wants several independent reviews of one code change lists a single read-only reviewer and sends the same brief to several threads of it.

*Workflow run.* The delegation route for work with many pieces. The lead's `system` prompt says when to start one. A research lead with a worker named "Web researcher" uses this line: "When there are more questions than a few spawns can cover, start a workflow run that gives each to Web researcher."

*`inline_agents`.* A key found under both `subagents` and `workflows`. A research lead with a low-cost worker sets it to `{"type": "disabled"}` in both places and names the worker in both `predefined_agents` lists. Reading then goes to the cheaper worker whether the lead spawns threads or starts a run.

*`agent_toolset_20260401`.* The toolset entry in an agent's `tools`. Its `default_config` object holds `enabled` and `permission_policy` (for example `{"type": "auto"}`), and its `configs` list holds per-tool entries such as `{"name": "grep", "enabled": True}`.

*Allowlist.* What `configs` becomes when `default_config` contains `"enabled": False`: the agent has only the tools that `configs` turns on.